When a real estate deal goes under contract, one plugin in the Claude marketplace can open a Dotloop loop, according to its listing on claude.com. Posting new listings is another task the same description includes, alongside lead work in Follow Up Boss, kvCORE and Lofty. Both tasks are listed for the plugin named Zapier for Real Estate.